**Where a Claude Managed Agents session runs its tools**

Claude Managed Agents separates the definition of an agent from the place where its work is carried out. The model, the prompt and the tools are settings on the agent. An *environment* is a different object, and it decides where those tools and the agent's code execute. Execution happens in a *sandbox*, which is an isolated workspace, a container for example, where the agent runs commands and works on files.

Two kinds of environment exist. The default is the cloud environment, in which Anthropic runs the sandbox. Every session receives a fresh Linux container of its own on Anthropic-managed infrastructure, isolated from other sessions and already stocked with common languages, databases and utilities. The developer picks the network rules and lists any extra packages to install, and has no hosts to operate.

The alternative is the self-hosted sandbox, which runs on the developer's own infrastructure. Claude itself does not move: it stays on Anthropic's side and determines which tool to call next. A *worker*, a program that the developer runs, executes the agent's bash and file tool calls on the developer's machines and returns each result. A worker can serve custom tools as well.

Because model, prompt and tools belong to the agent, one agent definition serves both kinds of environment unchanged.

Managed Agents is a beta feature and uses the beta header `managed-agents-2026-04-01`. The beta is offered on the Claude API, Amazon Bedrock, Claude Platform on AWS, and Claude Models on Google Cloud (Anthropic managed).